A newly appointed chief financial officer, Tomás, finds that his teams keep data in separate places and pass work along by hand. He is looking for a vendor that builds for his office as a whole and would like a one-line account of each candidate.

For BlackLine, that line comes from the company itself. On its Claude Marketplace listing, BlackLine calls itself the Agentic Financial Operations Platform for the Office of the CFO. It names three ways in which it helps finance and accounting teams: connecting data, automating complex processes, and orchestrating work across the financial ecosystem.

Tomás can match those three against his own complaints. Scattered records correspond to connecting data, manual steps correspond to automating processes, and handoffs between teams correspond to orchestrating work. The wording is BlackLine's self-description, so he should record it in his shortlist as the vendor's claim.